**New to Claude Tag here. What exactly is a "Bundle target"?**

A Bundle target is the record of a single attachment: one Claude Tag Bundle attached to one Slack channel or one Slack workspace. Think of it as the link between the Bundle and the place in Slack where it is attached. If you attach the same Bundle to three channels, each of those pairings has its own Bundle target. The object type is `beta_claude_tag_bundle_target`, and it lives on `beta/organization/claude_tag/bundles/targets`. Like the rest of the Claude Tag API, it is in beta and is open to Claude Enterprise organizations only.